Skill and plugin scanning checks third-party skills and plugins for malicious content on Enterprise plans, in Claude, Claude Cowork, and Enterprise plugin marketplaces. The scan runs outside the user's normal Claude session. For that reason it doesn't change how Claude responds to the user: the check happens in a separate place from the conversation, triggered when a skill or plugin is uploaded or edited.